Workspace credentials determine how a workload reaches each workspace on the Claude API. When you split traffic between a zero data retention (ZDR) workspace and a 30-day retention workspace, give your workloads a credential for each workspace they use, such as a service account's federated token. Claude Models on Google Cloud (Anthropic managed) and Claude Platform on AWS work differently: there, each request names its workspace instead.